`store.pool_max_conns` is the largest number of database connections that the pool of one self-hosted Claude Managed Agents server opens. The default is `24`, and the minimum is `4`. The setting applies only with `store.backend: postgres`, and its environment variable is `CMA_STORE__POOL_MAX_CONNS`. In the YAML settings file, the default looks like this:

```yaml
store:
  pool_max_conns: 24
```